# Questions from a finance lead about pooled budgets in Claude Enterprise

A pooled group budget in Claude Enterprise is one shared monthly amount that all members of a group draw from.

**Will we be warned before the pool is gone?**
Yes. Billing admins receive email alerts at 50%, 75%, 95% and 100% of the pool.

**What happens at 100%?**
Usage pauses for members of the group who have no other pooled budget left. They resume when an admin raises the pool or when it resets the following month.

**Some people sit in two pooled groups. Which budget pays?**
The largest pool is used first. Admins who want a different sequence can define one under Pooled budget priority.

**Can a department head manage only that department's pool?**
No. Setting pools requires being an Owner or Primary Owner, holding the Billing role, or holding a custom role with Billing (Can manage). The Billing permission covers the entire organization, so editing rights for one pool are editing rights for all of them.

**Can we update pools from a script?**
Not through the Admin API, where pools aren't available yet.

**Where is the amount changed, then?**
Go to Organization settings > Usage > Spend limits > By group/tier, open the menu for the group, choose "Edit limit," and set the Monthly pooled budget. A Member monthly limit can be added but is not required. For a group with no spend limit so far, use the add button on that tab and enter the pooled budget as part of adding the group.